**Print the estimate when there is one, hide the line when there isn't**

To show text such as `Session cost (estimate): $1.24` above the message box in Claude Desktop on third-party (3P), and nothing at all when no estimate arrives, a macOS or Linux program can rely on the app hiding the line after empty output. The app sends the cost only while `inferenceModelPricingEnabled` is on and the session has an estimate. The test `[ -n "$cost" ] || exit 0` handles the empty case in this status line shell script:

```sh
#!/bin/sh
LC_ALL=C
export LC_ALL
cost=$(sed -n 's/.*"total_cost_usd":\([0-9.]*\).*/\1/p')
[ -n "$cost" ] || exit 0
printf 'Session cost (estimate): $%.2f\n' "$cost"
```